**Getting more than three fields back from Asana**

If an Asana REST API record shows nothing but `gid`, `name` and `resource_type`, it is a compact record. The first of those, `gid`, is the object's key and is a string. To see additional fields, the caller names them in the request, as in this call for the authenticated user:

```
GET /users/me?opt_fields=name,email,workspaces.name
```

The asana-api skill in Anthropic's claude-tag-plugins repository describes this as expanding the record, and the parameter that does it is `opt_fields`.